After your organization creates its own skill with the Skills API, that skill has an ID such as `"skill_abc123"`. A Claude Managed Agents agent gains the skill when you place this ID in the `skill_id` field of an entry in the agent's `skills` array. In TypeScript:

```ts
{ type: "custom", skill_id: "skill_abc123", version: "latest" }
```

The field telling the platform that the ID refers to one of your own skills is `type`, set to `"custom"`.